`submit_audit_report` is the current TestDino MCP server tool that the `testdino-audit` skill uses to submit a completed audit report of Playwright test code. A completed report has two parts, a score and a markdown report. Where only the legacy `test_audit` tool is available, Claude submits through it instead, passing `score` and `markdownReport` together with this action:

```text
action: "analyze"
```